**Q: One Slack channel rejects every Claude Tag reply mode I send, even `automatic`. What's going on?**

That channel may be one that can't store a reply mode at all. The reply mode (`reply_mode`) is the setting for how Claude takes part in a channel, and in the Claude Tag API (beta, Claude Enterprise organizations only) some channels can't hold any value for it. These can include a channel stored under an Enterprise Grid's ID.

Such a channel keeps whichever mode people choose in Slack. Any value other than `null` that you send for `reply_mode` returns `400`, so switching from one mode to another in your request won't help. Have someone pick the mode in Slack.